An account executive at a logistics software firm keeps two windows open all day: one for Claude, where she drafts emails, and one for her customer records, where her deals live. She wants to ask Claude about a deal without pasting in the details by hand each time.

Anthropic's answer is Salesforce in Claude, a plugin that Anthropic built with Salesforce and released in beta. It brings a seller's accounts, opportunities, and pipeline into Claude, so the records she works from are available in the same place where she asks her questions. The plugin does this under the seller's existing Salesforce permissions. She sees in Claude the accounts and opportunities that her Salesforce access already covers, and she can use them to research companies, prep for calls, review pipeline, and draft CRM updates.